**`configDirectory` and `loginExpiresAt` in `claude auth status`**

Both `configDirectory` and `loginExpiresAt` are fields in the JSON printed by the Claude Code command `claude auth status`, and each has its own minimum version. `configDirectory` names the configuration directory that the CLI uses and requires Claude Code v2.1.268 or later. `loginExpiresAt`, present from v2.1.318, gives the latest expected end date of a stored login, or `null`.

```bash
claude auth status
```